**Showing users what a command produces**

A distributed Claude Code slash command can demonstrate itself before it runs by offering a "Try it now" invocation, a "What you'll get" list, and a sample of its results. In one invented security-audit example, the sample output includes lines like these:

```
🔴 Critical (2):
  - SQL injection risk in users.js:45
  - XSS vulnerability in display.js:23
```

That fictional command is `/analyze-code`, used to illustrate the showcase recommendation in the marketplace-considerations reference of the plugin-dev plugin's command-development skill.